A developer who looks for a credit token on a refused Claude request in a batch will not find one, and putting a retry into a batch will not redeem a `fallback_credit_token` either. These tokens belong to fallback credit (beta, Messages API), which bills previously cached tokens at the read price when a refused request moves to another model. They are neither issued nor redeemed by batch processing.